A warehouse-management copilot has a large catalog of tools, and most conversations need only a few. The developer's workaround is to edit the tool list mid-conversation whenever a new capability seems relevant. Each edit throws away the cached prompt, because modifying tool definitions invalidates the entire prompt cache in the Claude API.

Tool search combined with `defer_loading` avoids this. Tools deferred with `defer_loading` are left out of the system-prompt prefix, the opening part of the prompt that prompt caching reuses. When the model discovers a deferred tool through tool search, its definition is appended inline in the conversation history as a `tool_reference` block. The prefix is untouched, so the cache is preserved.

The developer can mark the rarely used warehouse tools with `defer_loading`, provide tool search, and remove the code that rewrites the tool list. New definitions then arrive in the conversation history.